# Review notes on a cma-dispatcher configuration change

The change below sets environment variables for `cma-dispatcher`, which hands Claude Managed Agents (CMA) work items to Kubernetes sandbox pods. The deployment runs with a real environment key.

```sh
ANTHROPIC_BASE_URL=http://host/@tenant
CMA_DISPATCHER_API_VERSION=auto
CMA_DISPATCHER_SANDBOX_SERVICE_ACCOUNT=default
GODEBUG=http2debug=2
```

**Line 1.** An `@` that follows a `/`, `?` or `#` makes both `serve` and `preflight` refuse the URL before any request, and the value is not shown. After the host, `@` must be written `%40`.

**Line 2.** `auto` asks the cluster for its `agents.x-k8s.io` version at start, but it needs the claim mode to be set, and this change has none. Add `CMA_DISPATCHER_CLAIM_MODE`, or pin `v1beta1` (the default) or `v1alpha1`. Under `v1alpha1`, `sandbox_claim` is refused.

**Line 3.** The dispatcher refuses `default` as the sandbox pods' ServiceAccount. Dropping the line restores `cma-sandbox`, which is also the default name for the SandboxTemplate and the SandboxWarmPool.

**Line 4.** Blocking. With `http2debug=1` or `http2debug=2`, Go writes every header of each HTTP/2 request the dispatcher sends, with its value, to standard error, plus up to 256 bytes of each body chunk received. That can put the environment key, the Kubernetes token and work item secrets in the log. The value 2 adds received headers and up to 256 bytes of each body chunk sent, so pod tokens, assignment nonces and the start of each handed-out work item can leak as well. Lowering it to 1 does not solve the problem, so remove it.

Suggested revision:

```sh
ANTHROPIC_BASE_URL=http://host/%40tenant
CMA_DISPATCHER_API_VERSION=auto
CMA_DISPATCHER_CLAIM_MODE=direct
```